**Q: What am I actually charged for with Claude Managed Agents? And is there a list price if we host it ourselves?**

Claude Managed Agents has two billing dimensions: tokens and session runtime. Tokens that a session consumes are billed at the rates of the Claude model in use. Session runtime is $0.08 USD per session-hour and accrues only while the session's status is `running`. A cost estimate for an agent needs both lines. These rates don't apply on Amazon Bedrock, where AWS does the billing. For self-hosted Claude Managed Agents, contact your Anthropic account team, which is where pricing for that option comes from.